**The `this account` ending on a fallback credit error**

`this account` is how the wrong-organization error for fallback credit ends on Claude Models on Google Cloud (Google managed) and Amazon Bedrock. Elsewhere the 400 `invalid_request_error` reads:

```text
fallback_credit_token: does not belong to this organization
```

Fallback credit is a beta (`fallback-credit-2026-07-01`) for retrying a refused request on another model without paying twice to cache the conversation. On these two platforms the token is bound to the caller identity. The remedy doesn't change with the wording: use the refused request's credentials for the retry.